**Checklist for authors of Claude Code rules, skills and hooks (2.1.84 to 2.1.86)**

Review a project's Claude Code configuration against these items.

- [ ] **List globs in YAML.** Rules and skills have a `paths:` field in their frontmatter, the metadata block at the top of the file. From 2.1.84 it accepts a YAML list of globs (wildcard file patterns):

```yaml
paths:
  - "src/**/*.ts"
  - "docs/*.md"
```

- [ ] **Check skill description length.** Release 2.1.86 capped descriptions in the `/skills` listing at 250 characters to reduce context usage. The `/skills` menu has been alphabetical since that release.

- [ ] **Know the other token savings in 2.1.86.** Content of files mentioned with `@` is no longer JSON-escaped. The Read tool uses a compact line-number format and deduplicates re-reads of unchanged files.

- [ ] **Add conditions to hooks.** A hook is a handler run on a named event. Release 2.1.85 introduced an `if` field that takes permission rule syntax, such as `Bash(git *)`, to filter when the hook runs and lower process spawning overhead.

- [ ] **Use full issue references.** Since 2.1.84, only the form `owner/repo#123` turns an issue or PR reference into a clickable link. A bare `#123` is not auto-linked.

- [ ] **Allow for hidden commands in team instructions.** Also from 2.1.84, slash commands unavailable for a user's auth setup are hidden. A teammate may therefore not see `/voice`, `/mobile`, `/chrome` or `/upgrade`.